A general manager has about two minutes between meetings and wants the gist of each defect investigation at the top. Her quality team worries that a shorter opening means losing the detail they rely on.

Both are served by one setting in Anthropic's Claude for Manufacturing plugin. The `root-cause-capa` skill follows the **Report depth** line in the plant's `## Plant context` block, which takes one of two values: `summary-first` or `full`. If the line is absent, it means `full`.

With `summary-first`, Claude is instructed to place a short summary above the full document, covering what was found, what it affects and what happens next. The summary is purely an addition: it moves nothing out and drops nothing. Every required field is still present in the document below it, so the team reads the same complete report.